**Keeping Claude Code working until a condition is confirmed**

For more autonomous work, you may want Claude Code to continue over several turns and not quit on its own first impression of being finished. A fast evaluator can make that call instead, checking a completion condition you supply with the `/goal` command. Because the transcript is all the evaluator reads, write a condition it can verify from what Claude outputs. Test results printed during the session qualify; something that never shows up in the transcript does not.